Last month the plant controller at a stamping shop found the same press stoppage listed twice in a downtime total, and he wants to know how a diagnosis can reach the daily report without that happening. The `breakdown-to-next-report` skill in the Claude for Manufacturing plugin addresses this by allowing no transformation between its two member skills. The reason is specific: `daily-production-report` already reads downtime events from the MES (manufacturing execution system) or from a historian export of machine data. A record arriving from `breakdown-diagnosis` is therefore a row in that same log, not a separate feed. If the two shapes differed, the report would have to reconcile them, and the skill says a reconciliation step between two sources of downtime "is exactly how a stoppage gets counted twice or dropped." Keeping one shape removes the need for that step.